**Any way to see how all my RPG Maker maps link up?**

The `/world-map` slash command does that. It belongs to Living World Kit Lite for RPG Maker, a plugin by oasis-b in the Claude marketplace for RPG Maker MV and MZ projects. The command draws every map of the game, together with the connections between maps, and presents the result as a diagram. For detail on an individual map, the same plugin has `/explain-map`, which walks through one map with its events, its exits and what happens where.